**Understanding what a chart or picture contains**

Information sometimes arrives as an image instead of text: a chart whose data needs analysis, or a picture whose contents need describing. For both tasks a person can use Anthropic's Claude. Its ability to interpret the content of images is what lets it assist with chart data and explain what is depicted.